Out of habit, the developer of a climbing gym's newsletter drafter reaches for a 2048-bit RSA key when asked to make the gym's own encryption key for Claude.

That size is too small. Customer-managed encryption keys (CMEK) for Claude Platform and Claude Enterprise accept three Azure Key Vault key types, each named by its `--kty` value:

- `oct-HSM` is hardware-protected AES at 256 bits and needs a Premium vault. Anthropic strongly recommends it for every new key.
- `RSA-HSM` is hardware-protected RSA at 3072 bits or larger, also in a Premium vault.
- `RSA` is software-protected, 3072 bits or larger, and works in a Standard or Premium vault.

With a Premium vault, the developer should choose `oct-HSM`. If the gym has only a Standard vault, `RSA` at 3072 bits or more is the one type available.